An office manager at a mechanical contracting firm has to tell her boss why they are skipping one contract and pursuing another, without writing a report.

The grant-rfp-writer skill in Anthropic's Small Business plugin covers this in its go/no-go reference: both answers are short and both name the reason. Its sample no-bid, a decision not to respond, cites the disqualifying requirement and notes when the bid could become a target:

```
NO-BID — Solicitation W912-26-R-0043, HVAC maintenance, Fort Whitfield

Reason: mandatory past performance requires 3 federal contracts over USD 500k
in 5 years. Okonkwo Mechanical has 1 (USD 310k, 2024). Hard disqualifier in
Section L.

Worth noting: this recompetes in 2029. Two more qualifying contracts by
then makes it a real target.
```

Its sample go gives one entry each to eligibility, mandatories, mechanics, capacity and odds, then ends with a recommendation and a flag for what needs doing that week.